The Claude Cowork built-in browser in Claude Desktop runs the same safeguards as the Claude in Chrome extension. Claude asks for permission before acting on a site for the first time, high-risk sites are blocked, and every action runs through safety checks that compare what Claude is doing with what the user asked for. These measures reduce but can't remove the risk of prompt injection, where instructions hidden in a webpage try to redirect Claude. Users should start with sites they trust, stay close to tasks with real consequences, and stop the task if something looks off.